Who executes a tool call in Claude Managed Agents depends on the kind of tool involved. If the developer's application performs the work and reports back, the tool is a custom tool. If Anthropic's orchestration layer runs a capability that a connected MCP server exposes, it is an MCP tool, configured with `mcp_toolset`. File operations, shell commands and web search belong to the third kind, the prebuilt Claude Agent tools in `agent_toolset_20260401`. Anthropic runs those, although a `self_hosted` environment hands the file and bash tools to the developer's own worker.